**Q: We'd like links such as `/summarize?file_id=file_011CNha8iCJcU1wXNR6q4V8w`, where our server passes the ID straight to Claude. Any problem with that?**

Yes, a serious one. A `file_id` is the identifier that the Claude Files API returns for an uploaded file, and files are accessible across the whole workspace, with no tie to the end user who supplied them. If your server forwards whatever ID arrives in the URL, one user could put in the ID of another user's upload and read its content. Never accept a `file_id` from end users or any other untrusted source. Treat these IDs as server-side references: store in your application which user owns which file, and have the server look up the `file_id` from that mapping before it builds the Messages request.